**Q: I look after the laptops at our agency, and I'm guessing Claude for Government Desktop can go out through the device management tools agencies normally use. Am I right about that?**

You are. Anthropic says that the Claude for Government Desktop application deploys through standard agency MDM (mobile device management) platforms. The application is built on the same one that Anthropic's commercial customers use, and it stores conversation history locally on the agency-managed device while inference runs inside a FedRAMP High authorized environment. Claude Code and Claude Cowork became available in it in public beta on July 7, 2026.